**Q: I made an active speaker tile in my Zoom Meeting SDK Custom UI app on Windows, positioned it and called `Show()`, but it doesn't follow whoever is talking. What did I miss?**

You most likely left out `Start()`. The Windows Custom UI example in the partner-built Zoom plugin of anthropics/knowledge-work-plugins warns that `Show()` alone is not enough for an active element. The active element, created with `VideoRenderElement_ACTIVE` and used as an `IActiveVideoRenderElement`, begins tracking the active speaker only when you call `Start()`.

```cpp
IActiveVideoRenderElement* pActive = dynamic_cast<IActiveVideoRenderElement*>(pElement);
RECT activeRect = { 0, 0, windowWidth, (int)(windowHeight * 0.7) };
pActive->SetPos(activeRect);
pActive->Show();
pActive->Start();  // Begin auto-tracking active speaker
```